# Decision guide: which MCP task status to report to Claude Code

An MCP server that answered Claude Code's `tools/call` with a task, under the MCP tasks extension, reports the job's state in each `tasks/get` response. Five `status` values exist; pick by what has happened to the job.

| Situation | `status` | What to send with it |
| - | - | - |
| Still running | `working` | Nothing extra; Claude Code polls again |
| The tool produced its result | `completed` | The normal `tools/call` result in a top-level `result` object |
| The task failed | `failed` | A top-level `error` object `{ code, message, data }`, required by the extension |
| The task was cancelled | `cancelled` | A `statusMessage`, if you want Claude to see a reason |
| The job needs an answer | `input_required` | `inputRequests` |

**Two routes to a failure.** A `completed` task whose `result` has `isError: true` is reported as a failure. With `failed`, Claude is told `error.message`; lacking that, `statusMessage`; lacking both, `Task failed`. A `cancelled` task without a `statusMessage` yields `Task was cancelled by the server`.

**Before choosing `input_required`.** `inputRequests` maps keys you choose to `{ method, params }`. Claude Code replies once per key through `tasks/update`, sending `{ taskId, inputResponses }` with each result under the matching key, and it ignores keys past the first 16 in a task. Consider where the user is: `elicitation/create` reaches a person in interactive terminal sessions, and `roots/list` is served outside the cloud but is not dependable in cloud sessions and claude.ai chats. A request Claude Code cannot serve leads it to ask your server to cancel the task.

**No custom values.** A status such as `queued` in a `tasks/get` response makes Claude Code request cancellation and report the task to Claude as failed.